**How server-side fallback stays on the answering model**

When one Claude model refuses a request and a second model replies, the rest of the conversation should continue on the second model. Developers who use server-side fallback, configured through `fallbacks` on the request, get this continuity from the feature itself: later turns are kept on the model that produced the answer. The name of this behavior on Claude Platform is sticky routing. Client-side fallback reaches the same result by a different means, its fallback state.